**Comparison: What QuickBooks and PayPal Each Contribute to cash-flow-snapshot**

In the worked example for the cash-flow-snapshot skill, part of Anthropic's Small Business plugin, two connectors feed the forecast. The business and its numbers are illustrative.

| | QuickBooks | PayPal |
|---|---|---|
| Data pulled | Accounts receivable aging; fixed costs as recurring accounts payable | Historical payment lag per customer, from settlements |
| Fields | Invoice, amount, due date, days outstanding; payroll, rent, software subscriptions | Mean lag, standard deviation, payments on record |
| Sample entry | Rent of USD 3,200 hits May 1 | Acme Corp: 18 days, 4 days, 11 payments |

QuickBooks says what is owed and when it is due. PayPal history says how late each customer has tended to pay.

Step 4 turns the combined data into a 30/60/90-day forecast. Its windows cover 0–30, 31–60 and 61–90 days, and each row lists expected inflows, expected outflows, net, a low figure and a high figure. The sample 31–60 day row shows USD 6,000 in, USD 3,680 out and a net of +USD 2,320, with a low of +USD 1,670 and a high of +USD 2,970.

Both risk types flagged in Step 5 draw on the two connectors together. A payroll crunch is flagged when the payroll date precedes the lag-adjusted arrival of receivables. That check uses low-band inflows (the forecast's low case) and carries a recommendation to confirm timing with the customers before payroll. Late-payer risk is flagged when one customer's usual lag moves its invoice beyond the payroll date.

An XLSX workbook accompanies the results, with three sheets named Summary, Detail and Risks. Its file name includes a date, as in the sample `cash-flow-snapshot-2026-04-23.xlsx`.